Ranked from cheapest to costliest, a million tokens read from the prompt cache costs $0.10 on Claude Sonnet 5.5 and 5.6, then $0.20 on Claude Sonnet 5, Opus 5.5, Opus 5.6, Fable 5.2 and Mythos 5.2. Next come $0.25 on Fable 5.1 and Mythos 5.1, $0.30 on Sonnet 4, 4.5 and 4.6, and $0.50 on Opus 4.5, 4.6, 4.7, 4.8 and 5. The top rates are $1 on Fable 5 and Mythos 5 and $1.50 on Opus 4 and 4.1. Anthropic lists these Fable, Mythos, Opus and Sonnet figures as cache hits and refreshes.